**Return types for screenshot, zoom and navigate in a custom Claude browser driver?**

For a subclass of `BetaAbstractBrowserToolset20260801`, the beta browser toolset class in Anthropic's Python and TypeScript SDKs, `screenshot` and `zoom` share one return type: `BetaScreenshotResult`. Claude reads that result as a single image block.

The `navigate` member has its own type, `BetaBrowserNavigateResult`. Claude reads it as a line of text in this format:

```
Navigated to {url} — {title} (HTTP {status})
```

As with any successful result from the toolset, both kinds end with a `browser_state` block built from your driver's state report.